**Q: Our security team already has a set of tools it relies on every day. I've heard Claude data can go into those rather than living somewhere separate. Is that right, and does it apply to Claude Platform as well?**

That matches what Anthropic says, on both counts. According to Anthropic's on-demand webinar "Securing & Governing Claude: The Compliance API and Security Integrations", Claude plugs into the security stack a team already runs. Two kinds of data flow into those existing tools: conversation content and activity events. Anthropic presents this as working across Claude Enterprise and Claude Platform, so it isn't limited to one of the two. How the flow works is the subject of the webinar's topic titled "Fitting Claude into your security stack."